**Is Claude's code execution tool available through cloud providers?**

Our team hasn't settled on where we'll call Claude from. We want the tool that lets Claude run its own Python. Is that limited to Anthropic's direct API, or can we get it through AWS, Google or Microsoft too?

**Answer:** It isn't limited to the direct API. As of October 2026, code execution, the server tool that runs Claude's Python in a container on Anthropic's side, runs in four places:

- the Claude API
- Claude Platform on AWS
- the Claude models on Google Cloud that Anthropic manages
- Microsoft Foundry deployments hosted on Anthropic

Note the qualifiers on the last two. The Google Cloud entry covers the models that Anthropic manages, and the Microsoft Foundry entry covers deployments hosted on Anthropic.